**Scope of `/policy-redraft` and its planned follow-ons**

`/policy-redraft`, a skill in the regulatory-legal plugin of Anthropic's claude-for-legal repository, follows the principle "One gap, one policy, one memo." It does not produce multi-policy redrafts, and it does not produce the "apply" workflow. Its skill file describes two commands as future skills: `:package`, for multi-policy fan-out, and `:apply`, which would include an approval gate.